**Filtering rate limits works, but reading the type back doesn't**

Weird one. With the Claude Admin API on version `2026-10-21`, I list rate limits using the `group_type` query parameter without trouble, yet `group_type` is absent from the response. Bug?

**Answer:** That's expected. The response field was renamed and the query parameter wasn't. In `2026-10-21`, rate-limit responses carry the value at `group.type`, meaning a `type` field inside `group`, and the old `group_type` field is no longer included. This holds when you list organization rate limits, when you list workspace rate limits, and in the response you get after setting a workspace's rate limits. Keep sending `group_type` as the query parameter on the list endpoints, and change only the code that parses the response.